Tokens, the smallest individual units of a language model, usually stay out of sight. Anyone who interacts with Claude or another language model at the "text" level reads and writes ordinary text, and the tokens are typically hidden from that view. They become relevant once a person examines the model's exact inputs and outputs, because the text given to the model is encoded into a series of tokens for processing.